**Q: I uploaded our Claude Desktop extension and got the success message, but my team can't install it. Did I miss something?**

Check whether your organization's desktop extension allowlist is on. The allowlist limits members on Team and Enterprise plans to approved extensions. While it's off, members can find your uploaded extension in the directory. When it's on, you have to add the extension to the list after uploading it:

1. In **Organization settings > Connectors**, open the three-dot menu on the extension's row and select **See details**.
2. Select **Add to your team**.

Claude shows **Extension added to allowlist.** Members then install the extension themselves from the directory in Claude Desktop.